**Three fields ending in `installation_preference`: what do they hold?**

*Writing a report against the Claude Enterprise Plugins API and need the full list of values.*

All three carry installation settings, which determine who can use an organization-owned plugin. The general field name is `installation_preference`; on the plugin and marketplace objects the value appears as `organization_installation_preference` and `default_installation_preference`. Each setting takes one of four values:

| Value | What members experience |
| --- | --- |
| `required` | Installed, with no way to remove it |
| `auto_install` | Installed, but removable |
| `available` | Installable on request |
| `not_available` | Hidden |

The difference between `required` and `auto_install` is removal: both install the plugin for the member, and only `auto_install` lets the member take it off. Member-owned plugins use shares instead to decide who can use them.